**`list_payroll_blockers` in payroll-prep**

`list_payroll_blockers` is Gusto's payroll-blockers check, which reports what stands in the way of a run. When Gusto is connected, the payroll-prep skill in Anthropic's small-business plugin tells Claude to call it before building anything. Each blocker returned is to be translated into plain English: what it means, who fixes it and where. The skill treats blockers as "a routing signal, not a failure." The run is still built and validated, and the deliverable becomes the run sheet with the blocker list attached.